`anthropic_federation_issuer` declares GitHub's OIDC issuer in the Anthropic Terraform provider for the Claude API. The issuer's signing keys come from OIDC discovery.

```hcl
resource "anthropic_federation_issuer" "github" {
  name       = "github-actions"
  issuer_url = "https://token.actions.githubusercontent.com"
}
```

An organization that already has a GitHub Actions issuer should not create another. Import the existing one and set `name` to its current name. If that issuer backs a rule with the `org:admin` scope, make subsequent changes to it in the Claude Console.